At a manufacturing company, a developer maintains an onboarding tracker and wants to separate changes pushed by the corporate identity system from those an admin made by hand in Claude. Her workaround compares timestamps between two exports. The Compliance API Activity Feed makes the distinction directly through `actor.type`, the value stating who or what performed an activity.

When an identity provider such as Okta, Microsoft Entra ID or JumpCloud pushes a change through SCIM directory sync, the actor type is `scim_directory_sync_actor`. That actor has three key fields: `workos_event_id`, `directory_id` and `idp_connection_type`. The last one is nullable, and example values are `OktaSCIMV2` and `AzureSCIMV2`.

The tracker can read activities from `GET /v1/compliance/activities`, mark those with this actor type as provider-driven, and show `idp_connection_type` when it has a value. A null there must not break the display.